Working on an assistant for a bicycle repair chain, Dennis has a container set up for what his agent should remember. He now wants to add single entries to it, such as notes on common brake faults, and to see which entries it already holds.

Those entries are memories inside a memory store, and the Anthropic TypeScript SDK handles them through the beta resource `client.beta.memoryStores.memories`. To add one, he calls `create(memoryStoreID, { ...params })`, which sends POST /v1/memory_stores/{memory_store_id}/memories and returns a `BetaManagedAgentsMemory`. To see them, he calls `list(memoryStoreID, { ...params })`, which sends GET to the same path and returns a `BetaManagedAgentsMemoryListItemsPageCursor`.

```ts
const memory = await client.beta.memoryStores.memories.create(memoryStoreID, { ...createParams });
const items = await client.beta.memoryStores.memories.list(memoryStoreID, { ...listParams });
```

For both of these methods, the first argument is the ID of the store.